**Q: We enabled Export and import between computers, but people say their skills and plugins didn't come over to Claude Desktop on the new machines. What else controls that?**

In Claude for Government, four kinds of data need a second admin switch on top of **Export and import between computers**:

| Data | Switch |
| - | - |
| Skills | **Let members create skills** |
| Scheduled tasks | **Scheduled tasks** |
| Plugins | **Let members add their own plugins** |
| Local MCP servers | **Let members add their own connectors** |

Check that the switch for each missing kind is on. Also tell members that skills, plugins, and scheduled tasks arrive turned off after they choose **Import as my own** for their zip file, so they need to turn on the ones they want.